**Q: My Claude re-ranking step is slow. It returns the reordered sections in full. Would switching to IDs really make much difference?**

Yes, returning IDs is much faster. In re-ranking, Claude reorders retrieved documents by relevance, and the order is the result you need from it. If each text chunk was given a unique ID ahead of time, Claude only has to return a simple list:

```json
["1p5g", "51n3", "ab83"]
```

Your current setup has Claude copying entire document sections, and you wait for all of that text. The Claude Academy course "Claude with Amazon Bedrock" recommends the ID approach for this reason. Re-ranking still adds some latency compared with hybrid search alone, because you still wait for Claude's response, but that response is far shorter.